Harbor staff at a ferry operator report two oddities in a timetable channel that their workspace shares with the maintenance workspace of the same Slack Enterprise Grid. Claude replies although their workspace turned it off, and its access seems different since the sharing began.

Both symptoms match limits of auditing with the Claude Tag API, a beta available only to Claude Enterprise organizations. In a channel shared across Grid workspaces, Claude can be on because it's turned on for the same channel under another workspace. Sharing a channel with another workspace also changes which Claude Tag Bundles apply there. A Bundle is a named set of access, such as connectors and repositories.

The developer checks whether Claude is turned on for the channel under the maintenance workspace, then reviews Bundle attachments again. One caveat remains: in a shared channel, Claude might use only the organization's Slack defaults, regardless of the API response.